One customer inquiry lands with four lines: a PDF drawing, a part close to one made last year, a paragraph of dimensions, and a STEP file. The estimator wonders whether all four can be modelled the same way.

They cannot. The design step of the `rfq-to-quote` skill in the Claude for Manufacturing plugin builds each line's Fusion model by its geometry path. Path C2 builds from the drawing. Path B opens a different prior part's model, applies the drawing's changes and saves a new document; the prior model is never overwritten, and B falls back to C2 when that model is unavailable. Path A builds from text specs, marks every dimension `from_text`, and yields a ROM (rough order of magnitude) only, never a firm quote. Path C1 imports the STEP file and reads it, generating nothing, and the import is treated as unverified.